Legacy ZDR is the setting for the one exception to the data-retention status of the Claude Managed Agents session event stream (beta). The feature is not eligible for Zero Data Retention (ZDR), except for self-hosted Managed Agents under Legacy ZDR. Sessions are stateful resources, and their transcripts are kept until you delete them.